After switching a podcast show-notes generator to Claude through the OpenAI Python SDK, a developer opens the usage dashboard. The totals look right, but two breakdown panels show nothing, and the developer suspects a parsing bug.

No bug is involved. In the Claude API's OpenAI SDK compatibility layer, which lets OpenAI SDK code test Claude models, the three counters `usage.prompt_tokens`, `usage.completion_tokens` and `usage.total_tokens` are fully supported. The two breakdown fields, `usage.prompt_tokens_details` and `usage.completion_tokens_details`, are always empty. The dashboard should chart the three counters and hide the detail panels for these requests.

```python
import os
from openai import OpenAI

client = OpenAI(
    api_key=os.environ.get("ANTHROPIC_API_KEY"),
    base_url="https://api.anthropic.com/v1/",
)
response = client.chat.completions.create(
    model="claude-opus-5-6",
    messages=[{"role": "user", "content": "Write show notes for a gardening episode."}],
)
print(response.usage.prompt_tokens)
print(response.usage.completion_tokens)
print(response.usage.total_tokens)
```